**Q: I'd like to try Claude without paying anything first. What do I actually get on the no-cost tier?**

Claude's Free plan includes chat on web, iOS, Android and Desktop. You can create Artifacts and use Claude Design, Claude Docs, Claude Sheets, Claude Slides and Claude Whiteboards. You can also create and edit files with code execution.

Free further includes connectors, desktop extensions, incognito chats, memory, skills, user preferences, voice mode and web search. Projects are included with a cap of up to 5, whereas Pro, Max and Ultra list Projects without that number. Usage on Free is listed as "Limited" for both the 5-hour limit and the weekly limit.